**Decision Guide: The Coinbase Connector in Claude or the Coinbase App?**

The Coinbase connector, available through the Claude marketplace on claude.com, lets users view their Coinbase account from within Claude. Its access is read-only, so the choice between the connector and the Coinbase app depends on whether a task involves looking at information or making a trade. The cases below pair common tasks with the right place for them and name the related tools, which are the connector's individual operations.

**Reviewing past orders.** This task suits the connector. Its three order tools are `coinbase_orders_list`, `coinbase_orders_get` and `coinbase_orders_fills`.

**Checking portfolios.** The connector handles this as well, and its portfolio tools are `coinbase_portfolios_list` and `coinbase_portfolios_get`.

**Checking balances or fees.** Both are among the account details that the connector's listing says users can view in Claude.

**Looking up a product or a market price.** Use the connector, which devotes six tools to product and market data: `coinbase_products_list`, `coinbase_products_get`, `coinbase_products_ticker`, `coinbase_products_candles`, `coinbase_products_book` and `coinbase_products_best_bid_ask`.

**Previewing a trade.** Go to the Coinbase app. The connector's listing sends users there for previews.

**Placing a trade.** This also requires the Coinbase app. The presence of order tools in the connector does not change that, because its access remains read-only.

Some tasks involve both places. A user who wants to see a market price and a past order before buying can check those in Claude through the connector, then open the Coinbase app to preview and place the trade.